The scope of a customer-managed encryption key (CMEK) can be narrower than everything Claude stores. A CMEK key, which the customer creates and controls in AWS KMS, Google Cloud KMS, or Azure Key Vault, is used by Anthropic to encrypt certain data at rest. Other data can stay under Anthropic's key. The product the organization uses, such as Claude Platform or Claude Enterprise, decides what the customer's key encrypts and what remains under Anthropic's key.